**Am I right that Claude Code now shows when it's waiting on one of my hooks, and that I can back out?**

Yes, with some specifics. Claude Code 2.1.271 improved hook feedback for four hook types: SessionStart, UserPromptSubmit, PreToolUse and SessionEnd. While one of these runs, the spinner says so and shows the elapsed time, so you can see that a hook is running and how long it has taken. The cancel behavior added in that release is narrower than the spinner feedback: pressing Esc cancels a prompt that is waiting on a SessionStart hook.